Bloomberg and SEC are the fallback for a comparable company analysis when the preferred Model Context Protocol connectors, S&P Kensho MCP, FactSet MCP and Daloopa MCP, are not available. Whichever is used gets recorded in the notes part of the spreadsheet. Formulas come next, in rising order: margins and other simple ratios first, then multiples like EV/Revenue (enterprise value over revenue), then cross-checks. These are the gather-data and build-formulas steps of the workflow in Anthropic's comps-analysis skill, from the market-researcher plugin of the financial-services repository.